`memory` is a tool category, one of the named groups of pre-built tools, in the breakouts of Anthropic's Python Agent SDK workshop (`anthropics/agent-sdk-workshop`). It provides two tools, `save_memory` and `list_memories`, and it writes to the file `memory_store.json`. The category is useful for any agent that should improve over time. It is switched on in the breakout's `config.py`.

```python
TOOL_CATEGORIES = ["memory"]
```